# Four mistaken assumptions about tool use on the Claude API

**"Tool output needs a `tool` or `function` role."**
Some APIs separate tool use that way. The Claude API builds it into the `user` and `assistant` message structure instead. A message holds an array of `text`, `image`, `tool_use` and `tool_result` blocks. Claude's `tool_use` blocks, which request a tool, appear in `assistant` messages with its other generated content. Your `tool_result` blocks, which answer those requests, appear in `user` messages with other client content.

**"A `server_tool_use` block without a result means the result was lost."**
A server tool is one that Claude runs internally. When its block has no matching result block, the call is simply unfinished. This can happen in a response that also contains a client `tool_use` block for your code to run. The server tool's result block shows up in a later response.

**"A failed web search stops Claude from answering."**
If a server tool hits an error, such as a network issue during web search, the API returns the error inside that tool's result block. In most cases Claude then tries another approach or explains the situation to the user. "Most" is not "all", so avoid designing around a guarantee.

**"The place to fix an invalid call is always the error handler."**
Sending a `tool_result` with `is_error` set to `true` does let the conversation continue. Still, a call that omits required parameters usually shows that Claude lacked the information to use the tool correctly. While you are developing, the best approach is to write more-detailed `description` values in the tool definitions and try the request again.